**How an executor knows when to ask for help unprompted**

A developer who writes nothing about the advisor in the system prompt may still see the Claude executor model consult it early in a complex job or after running into trouble. That nudge comes from the description built into the beta advisor tool, type `advisor_20260301`. Research tasks typically work with this default alone. Coding is different, because without system-prompt steering the executor tends to call the advisor too rarely there.